**What happens when an MCP proposal misses its release deadline**

An author whose Model Context Protocol (MCP) proposal is not finished in time has not been rejected. The proposal slips to a later specification release and gets another chance there, while the scheduled release goes out on its date. Waiting for stragglers would push uncertainty into planning for the following release, which is why scope is deferred instead. This rule belongs to SEP-3398, the Release Cycle Updates process proposal accepted 2026-10-14.